**Q: Required fields for a handoff into the corporate-legal closing checklist?**

Five. In the corporate-legal plugin of Anthropic's claude-for-legal repository, a handoff is how an upstream skill passes a pre-closing action to the closing-checklist skill, and its schema requires `item`, `category`, `source`, `blocking` and `severity`:

```yaml
handoff:
  # Required fields
  item: "[Counterparty or action, one line]"
  category: "[Third-party consents | Shareholder / board action | Regulatory filing | Release / termination | Escrow / holdback | Closing deliverable]"
  source: "[Contract name / statutory section / VDR path + Bates]"
  blocking: true  # unless the agreement has a materiality qualifier
  severity: "[🔴 / 🟠 / 🟡 / 🟢 — carried from upstream, see severity-floor rule in CLAUDE.md]"
```

`blocking` is true unless the agreement has a materiality qualifier. `severity` is one of 🔴, 🟠, 🟡 or 🟢, carried from the upstream skill under the severity-floor rule in CLAUDE.md. `category` takes one of the six values shown.